**Q: Where does Claude put the files when it writes a Claude Code mod for me, and why am I approving every file even in `acceptEdits` mode?**

Each mod gets its own directory inside the session's mods folder, which is `~/.claude/dev-mods/` followed by the session's ID. A mod that shows the git branch could have a full path like this:

```text
~/.claude/dev-mods/3f2a9c1e-5b7d-4e8a-9c21-6d0f4b8a7e13/git-branch/
```

The prompts appear because the mods folder is a protected path. In both `default` and `acceptEdits` permission modes, Claude Code asks you to approve each of the mod's files before Claude creates it. Creating mods needs Claude Code v2.1.287 or later.